**Q: We're letting backend services call our MCP server with machine-to-machine OAuth tokens. Can we check the token once when a service first connects and trust it from then on?**

No. An MCP server that accepts tokens under the OAuth Client Credentials extension (`io.modelcontextprotocol/oauth-client-credentials`) must validate the access token on each request, and that check covers the token's audience as well as the token itself. This extension is the one that lets a client with no user present, such as a background service or CI job, get a token from the authorization server using its own credentials. The client sends it as `Authorization: Bearer <access_token>` on its HTTP requests, so every request that reaches your server carries something to validate.